Ending access to a Claude artifact can be done for a single person or more broadly, from Claude on the web or Claude Desktop (the iOS and Android apps can't change sharing settings). For one person you added, select "Remove" from their access level. To stop sharing, Team and Enterprise users pick "Only people invited," and Pro, Max, and Ultra users pick "Only you." A Team or Enterprise owner can separately take outside access away from an individual artifact. The two options appear under Who has access, in the menu that opens when you click "Share."